Rafael writes infrastructure scripts, and his pull request looks finished: the **Claude Approvals** check has passed. GitHub still won't let him merge, and he suspects the check's result didn't register.

Claude Approvals reports who still has to approve according to its own policy, while GitHub's branch rules can set requirements of their own. The first step is to read the rule that GitHub's merge box names, since that is what is blocking the merge.

If the rule asks for a review, GitHub's branch rules require one that the Approvals policy doesn't. The fix is to have someone other than the author approve in a GitHub review. Rafael opened the pull request, so he asks a teammate to submit that approval.